# Questions and answers: a stopped Claude Code session won't open

These answers cover background sessions in Claude Code, which run without an interactive terminal of their own and show as rows in agent view.

**Why does Claude Code refuse to open a stopped row whose conversation exists?**
The saved conversation is open in another live Claude Code process on this machine. Starting a second process would mean both write to one transcript, and Claude Code refuses to do that.

**The row shows `Open in a terminal`. What has my conversation?**
Something other than a background session, for example a terminal where you resumed it or a `claude -p` run. The accompanying message is `Can't open — this session is running in another terminal`. Keep working in that process, or exit it or let it finish before trying agent view again.

**What if the message is `This conversation is already open in another running Claude session — use that one, or close it and try again`?**
Another background session is the holder. Either use it, or stop it and then retry.

**I see `This session has no saved transcript — it was stopped before its first response finished`. Is this the same problem?**
No. Here there is nothing to resume. You sent the session to the background with `←` or `/background`, it stopped before running a turn of its own, and Claude Code couldn't locate the conversation it came from. According to the message, if the session was backgrounded from another conversation, that conversation is still intact.

**How do I get a session with no transcript running?**
Press `Enter` twice on its row in agent view, or run `claude respawn <id>` using the ID printed in the message. Either one starts the session fresh.